**Why a bearer-token gateway key appears twice in a GitHub Actions step**

When Claude Code GitHub Actions runs through an LLM gateway (an organization's proxy to the model provider) that authenticates with bearer tokens, the same gateway key is assigned to two variables:

```yaml
steps:
  - uses: anthropics/claude-code-action@v1
    env:
      ANTHROPIC_BASE_URL: https://llm-gateway.example.com
      ANTHROPIC_API_KEY: ${{ secrets.GATEWAY_API_KEY }}
      ANTHROPIC_AUTH_TOKEN: ${{ secrets.GATEWAY_API_KEY }}
```

Each copy has its own job. Before Claude Code starts, the action checks for a credential, and `ANTHROPIC_API_KEY` satisfies that check, so it must not be dropped. The value that reaches the gateway in the `Authorization` header comes from `ANTHROPIC_AUTH_TOKEN`.